The Sentry plugin for Claude Code gives real-time access to a user's error data, according to its listing in the Claude plugin marketplace on claude.com. The listing names three things that come with that data: severity indicators, metrics on user impact, and direct links to the corresponding issues in Sentry.